Who operates the system that processes the data matters for coverage of protected health information (PHI) under Anthropic's Business Associate Agreement (BAA). If a partner runs the platform, as with Claude Models on Google Cloud (Google managed) and Amazon Bedrock, that platform's compliance documentation is the place to look. If an outside tool or service attached to your application handles the data, that processing is uncovered as well. Both cases are listed exclusions from HIPAA readiness, Anthropic's arrangement for PHI on the Claude API.